"The best at tool use right now, and that translates to code" was one startup CTO's opinion of Anthropic's models in November 2025, reached after he had tried every coding tool and basically every model. The speaker was Jack Stettner of Ambral, quoted in Anthropic's article "How three YC startups built their companies with Claude Code." He had settled on researching first, planning second and implementing last (Opus 4.1 for the first two steps, Sonnet 4.5 for the third), an approach that beat his other experiments and drew on what Dexter Horthy was doing at HumanLayer.